To know what to tackle first among failing compliance tests on Vanta's security and compliance platform, a user working in Claude can have the failures prioritized. There are three ways of doing so: by framework, by cloud provider, or by status. The skill that handles this is List Tests, part of the Vanta plugin for Claude.